**We already have a wrapper around the Claude API SDK client that passes user profile IDs. Any reason not to reuse it for Amazon Bedrock?**

Yes, there is: it puts the ID in the wrong place. The SDK client for the Claude API sends the user profile ID in the `anthropic-user-profile-id` header, and Amazon Bedrock doesn't read that header. A request with the ID only in the header isn't attributed to your end customer. Don't count on an error to reveal the problem, either.

Amazon Bedrock expects the ID in the request body, in a top-level `user_profile_id` field. Use a client built for Bedrock, such as the latest SDK client for `bedrock-mantle` (`AnthropicBedrockMantle` in Python), which puts it there for you.